**Deal multiples usually come in above trading multiples, right? I want to check before I use the initiating-coverage skill.**

Yes. The valuation-methodologies reference of the initiating-coverage skill, in the equity-research plugin of Anthropic's anthropics/financial-services repository, says precedent transaction multiples are typically higher than trading comps multiples. Precedent multiples come from prices paid for similar companies in M&A deals, while trading comps multiples come from how similar companies are valued in the public markets. The reason for the gap is that deal multiples include a control premium, the amount by which an offer price exceeds the target's unaffected stock price. The reference says "typically", so this is a general pattern. Its illustrative example sets a 13.0x precedent EV/EBITDA multiple against an 11.0x trading comps multiple.